To obtain a device code from Zoom, a browserless device sends just one value, the app's `client_id`, form-encoded as `application/x-www-form-urlencoded`. In the Zoom plugin's OAuth flows guide (anthropics/knowledge-work-plugins), the example request for this step includes no Authorization header at all. It is the opening move of Zoom's Device Authorization Flow and goes as a POST to `https://zoom.us/oauth/devicecode`, wrapped in a function named `requestDeviceCode`:

```javascript
const requestDeviceCode = async () => {
  const response = await axios.post(
    'https://zoom.us/oauth/devicecode',
    qs.stringify({
      client_id: process.env.ZOOM_CLIENT_ID
    }),
    {
      headers: {
        'Content-Type': 'application/x-www-form-urlencoded'
      }
    }
  );

  return response.data;
};
```